Grace, a chief of staff, finishes an animated explainer for Friday's company meeting and messages her manager: "It's done, take a look in Claude." He replies that he can't see anything. They belong to the same organization on a Team plan, so she had assumed her work would show up for him.

The animation was made with Claude Motion, a beta feature on Team and Enterprise plans, and Motion animations begin as private to the person who created them. Her manager sees nothing because she hasn't shared it yet.

The fix is short. Grace opens the animation, which is saved in her **Artifacts** tab, and clicks "Share." If her manager would like a video file, she can also click "Export" and choose MP4 to download one.